**The cache lookback limit of 20 positions**

The 20-block lookback is how far the Claude API searches back for the previous prompt cache entry. A single turn that appends more than 20 positions can put that entry out of reach, and explicit `cache_control` breakpoints are then preferred to automatic caching. Positions are not always equal to blocks: consecutive `tool_use` blocks collapse into one position, and a run of `tool_result` blocks likewise collapses into one.